A restaurant owner has read plenty of pros and cons about a point-of-sale supplier. What she lacks is a verdict, and some idea of what to say if she goes back to the sales representative.

The `/vendor-review` skill, from the Operations plugin in Anthropic's anthropics/knowledge-work-plugins repository, closes its output template with both:

```markdown
### Recommendation
[Proceed / Negotiate / Pass] — [Reasoning]

### Negotiation Points
- [Leverage point 1]
- [Leverage point 2]
```

The final recommendation is one of three options: Proceed, Negotiate or Pass. It comes with reasoning, so she can see why that option was chosen. Directly after it is a list of leverage points to use in negotiation. To reach this ending, she invokes `/vendor-review` with the supplier's name or proposal and provides the context and details that the skill asks for, such as pricing and contract terms.